An email address, a user ID, a group ID, an object type and a timestamp appear for each member in the example successful (200) response when a Claude Enterprise organization lists an RBAC Group's members. Their field names are `email`, `user_id`, `rbac_group_id`, `type` and `created_at`, with the timestamp written like "2024-10-30T23:58:27.427722Z". The call that returns them is the Claude API's beta List RBAC Group Members endpoint, which is limited to Claude Enterprise organizations.